The Clear Street plugin in the Claude marketplace carries tools for market data and news. Its list includes `get_market_data_snapshot`, `get_market_data_daily_summary`, `get_market_hours`, `get_clock` and `get_news`. The listing describes the plugin, Clear Street MCP, as providing real time market data and finance news along with a user's Clear Street account information.